A member may find that a locally stored skill works in the Claude Code terminal and the Code tab but not in Claude Cowork. That is the expected result of the HIPAA configuration for Claude Code (local mode) and Cowork (local mode) on Claude Enterprise. The terminal and Code tab allow skills and plugins kept on the member's computer unless managed settings disable them, with no coverage under Anthropic's Business Associate Agreement (BAA). Cowork use is equally uncovered, and it requires an Owner to first enable the setting named Skills.